**Exercise: accept or reject these six paths**

An application uses the Claude API text editor tool with a fixed project root of `/srv/shop`. Every `path` that Claude supplies is untrusted model output, so the handler resolves it to canonical form and checks containment before any command executes. Decide on each value, then compare.

1. `src/cart.py` resolves to `/srv/shop/src/cart.py`. Accept.
2. `../billing/rates.csv` climbs out through `..`. Reject.
3. `/etc/hosts` is absolute and outside the root. Reject.
4. `assets/shared/logo.svg`, where `shared` is a symlink to `/mnt/common`, looks local but resolves elsewhere. Reject.
5. `%2e%2e%2fbilling` is traversal written in URL encoding. Reject.
6. `/srv/shop/README.md` is absolute but inside the root. Accept.

Case 4 shows why inspecting the raw string is not enough. Use the path utilities that ship with the language. In Python:

```python
from pathlib import Path
from urllib.parse import unquote

ROOT = Path("/srv/shop").resolve()

def confine(raw):
    for candidate in (raw, unquote(raw)):
        if not (ROOT / candidate).resolve().is_relative_to(ROOT):
            raise PermissionError("path escapes the project root")
    return (ROOT / raw).resolve()
```

Testing the decoded form as well catches case 5. Only the value that `confine` returns should reach the filesystem. The raw `path` never goes directly to `open()`, `writeFile` or `unlink`.

A rejection still needs an answer. Send the error format that the text editor and bash tools share, so that Claude can recover:

```json
{"type": "tool_result", "tool_use_id": "...", "content": "path escapes the project root", "is_error": true}
```